**Our browser agent works early on, then gets rejected deep into a long session with lots of screenshots. Same screenshot size throughout. Ideas?**

Count the images in the request. Once a Claude API request holds more than 20 images, a stricter per-image limit applies. The API doesn't downscale images returned for the browser use tool (`browser_toolset_20260801`), so a screenshot or zoom image that exceeds that stricter limit, or your model's regular image size limits, is rejected outright.

Resize the images yourself before returning them. Claude's coordinates then refer to the smaller image, so scale them back up by the inverse of your factor before dispatching: after shrinking by 0.5, multiply `x` and `y` by 2. Pick one size and keep it, because the viewport size is inferred from your screenshots.